**Who can link** offers different ways to open an organization-only Sign in with Claude OAuth app (beta), depending on its approval history. If Anthropic has approved the app, **Any Claude user** is available, and the homepage must be on a proven domain. If it hasn't, **Test users only** is available: add up to 10 members under **Test users** before you save, and then publish the app. Members can lose sign-in until Anthropic approves the app.